# Troubleshooting: failed writes to an RBAC Group's Claude Code managed settings

These entries cover `POST /v1/organizations/claude_code/managed_settings/rbac_groups/{rbac_group_id}` in the Claude Code Managed Settings API (beta, Claude Enterprise organizations only). Start by reading `error.details.error_code` in the response body, since that field carries the endpoint's specific error codes.

**The response is 404.** There are several possible causes. If the code is `rbac_group_not_found`, the ID in the URL does not name one of your organization's RBAC Groups. A `404` also comes back when the request lacks the header `anthropic-beta: ce-claude-code-managed-settings-2026-10-06`, which every request needs, or when the organization is not enabled for the beta.

**The response is 400 with `rbac_group_order_limit_exceeded`.** The RBAC Group order, `rbac_group_order`, is full: it already has as many groups as are allowed. Delete the settings of some other group first.

**The response is 503.** Do not assume that nothing happened, because the write may have applied. Sending the same request again is safe.

**The response is 400 with a different code.** The endpoint can also report any of these with status 400:

- `cmek_feature_unsupported`
- `cmek_key_disabled`
- `request_body_timeout`
- `settings_document_limit_exceeded`
- `settings_history_limit_exceeded`

**The response is 403 with `sandbox_egress_restricted`.** This is the one endpoint-specific code that arrives with status 403.

**The error matches none of the above.** The general HTTP errors of the Claude API can occur on this method as they can on any other, so an error handler should keep a fallback branch.